Four causes of broken thinking were measured in an agent on Opus 5.5+, and three are repaired. The fourth still edits earlier turns, so the Claude API's preserved-thinking check, which compares replayed history with what each thinking block recorded, will keep finding mismatches. Failing requests is not permitted in production in that state. The agent needs the stopgap that loses some reasoning and keeps answering, which is `prefix_mismatch_behavior` set to `"drop_block"`. The loud alternative, `"error"`, becomes eligible once no measured cause remains open and a mismatch could only signal a bug.